# If-then rules for Claude tool calls that don't simply run and return

With parallel tool use, a single Claude API turn can hold several `tool_use` blocks, and the next user message answers each with a `tool_result` block. These rules cover the less routine cases.

**If you have no special needs about how calls run,** use the SDK Tool Runner. It deals with multi-call responses and formats the results, which makes it the recommended route for most applications.

**If you need custom batching, ordering or error handling,** write the handling manually. Direct control over execution is the reason to do without the Tool Runner.

**If you decide against running a call,** answer it anyway. Return a `tool_result` with the call's `tool_use_id`, `"is_error": true` and a short reason in `content`. After a failed write in a sequential batch, that reason might be "Not executed: the preceding write_file call failed."

**If the calls belong to the computer use tool or the browser use tool,** treat several member tool calls in one turn as a batch action. Execute them one at a time from first to last, and go no further once one fails. Each of the two tools specifies the exact text for the calls left over, so don't substitute your own sentence.

**If a custom tool is slow,** consider async tools. This optional feature lets the call's `tool_result` in the next user message carry `status: "running"`, with the tool's output following in later messages.

A skipped call and a running call are different situations. `is_error: true` with an explanation reports a call that wasn't executed, while `status: "running"` marks a call whose output is still to come.